**Naming a simulator in a Claude Code Desktop prompt**

A simulator name in your prompt decides which device Claude uses in Claude Code Desktop's iOS Simulator pane, which is in public beta on macOS. Claude uses the named simulator even when another parallel session is already using it. Two sessions whose prompts both name iPhone 17 therefore end up on the same simulated device. To give each session its own simulator, name a different one in each prompt, such as iPhone 17 in one session and iPhone 17 Pro in the other.